**Cookie import, sign-in codes and client certificates in the built-in browser**

Not every built-in browser setting in Claude Desktop on 3P (third-party deployments) is marked for the Admin Console. Three Capabilities keys lack that badge and are set through an MDM profile, the local configuration file or a bootstrap server, unless a label on the key says otherwise. Importing cookies from other browsers is governed by `builtinBrowserDataImportEnabled`. One-time sign-in codes are governed by `builtinBrowserSignInCodesEnabled`. The sites allowed a client certificate, both in the built-in browser and in preview panes, are set with `builtinBrowserClientCertificateHosts`.